**Shape of `sources` in a Get Slack Channel response**

`sources` names the settings level behind each value of a Claude Tag channel in the Claude API's beta Get Slack Channel endpoint. The example response has one member per setting: `enabled`, `environment_id`, `guest_policy`, `instructions`, `model` and `reply_mode`. Five of them are single objects with `slack_channel_id` and `type`, while `instructions` is an array of such objects. Two members show the difference:

```json
"model": {
  "slack_channel_id": "slack_channel_id",
  "type": "slack_channel"
},
"instructions": [
  {
    "slack_channel_id": "slack_channel_id",
    "type": "slack_channel"
  }
]
```